Revising and resending the last thing you wrote in a Cowork or Chat session became possible for users of third-party (3P) Claude Desktop deployments on 2026-09-04. That release, v1.46388.1, also repaired a Chat bug in which choosing "Restart conversation from here" had no effect. The control for revising was a new Edit button, placed on the most recent message you had sent.